After checking a large payroll workbook, an HR administrator counts the broken cells named in the report and wonders whether that list is the whole problem. It may not be. The report comes from `recalc.py`, the recalculation script in Anthropic's xlsx skill (anthropics/skills repository), which returns JSON with these fields: `status`, either `success` or `errors_found`; `total_formulas`; `total_errors`; and an `error_summary`. That summary names up to 100 cells per error type, so a workbook with more errors of one type will have some locations left out. The field `locations_truncated` says how many were withheld. The skill's advice is to trust `total_errors`, not the length of the list, then fix what the summary names and run the script again.